LetMeWatch is a plugin listed in the Claude marketplace on claude.com. Its listing opens with the line "Give Claude eyes for video." According to that listing, the plugin extracts key frames from a video using scene detection and lets Claude analyze what the video shows. The listing names screen recordings, bug reports and tutorials as examples of what Claude can analyze with it, and it extends the claim to any video content.